**Q: Our client team can't ship reconnect logic before the upgrade from 0.16.0 to 0.20.0. As the operator of self-hosted Claude Managed Agents, can I stop quiet event streams from being dropped?**

You can buy time by raising `limits.event_stream_idle_timeout`. Releases after 0.16.0 began closing an event stream after 10 minutes without an event. The client gets no error when that happens, and the turn might still be running, so a client that doesn't reconnect can lose track of work in progress.

Treat the higher timeout as a stopgap. The lasting fix is in the clients: when a stream closes, they should reconnect and list past events.